Outdated SDK clients fail at user profiles in three distinct ways on Claude Models on Google Cloud (Anthropic managed). The largest group addresses the calls to the workspace URL: Python before 2.3.0, TypeScript `@anthropic-ai/google-cloud-sdk` before 1.1.1, Java before 3.3.0, C# `Anthropic.GoogleCloud` before 1.0.1 and PHP before 1.3.0. Go before 2.3.0 exposes user profiles only as `client.Beta.UserProfiles`. Ruby before 2.3.0 raises `NotImplementedError`. Use the latest client or call the organization-level base URL.